**Q: My background hook in Claude Code outputs a `systemMessage`, but nothing shows in my terminal. Where does an async hook's output go?**

It goes to Claude rather than to you. After an async hook (a command hook with `"async": true`) exits, Claude Code takes the `additionalContext` and `systemMessage` fields from the hook's JSON response and delivers them to Claude on the next conversation turn. You don't see either field's text in the terminal, so a quiet screen doesn't mean the hook failed.

One exception is repeated `SessionStart` output: Claude Code skips it when the text matches what Claude last received from that hook, unless a synchronous `SessionStart` hook has added other text since. Before v2.1.295, the same text was added again on every resume.